**Briefing: read-only tool calls and other hook changes for Claude Code mods**

An entry in the claude.com changelog, filed under the Plugins feature, is titled "A mod can now let read-only tool calls through and ask a person about the rest". It covers Claude Code mods, which act through hooks, meaning code that runs in response to named events such as `tool.check` and `settings.read`. The headline change is that a mod can now see when a tool reports its call as read-only.

*The new field.* A mod's `tool.check` event now has `e.isReadOnly`. The field is set when the tool reports the call as read-only, so the information comes from the tool itself. A hook can use it to sort calls into two groups, letting the read-only ones through and asking about the others. The entry illustrates this with a hook that passes read-only GitHub calls and asks a person about the rest.

*Settings.* Hooks on `settings.read` now receive each settings layer, and they can rewrite the merged settings, which are the result of combining those layers. This gives a managed mod a way to make an organization's setting a ceiling.

*Skipped hooks.* A plugin that runs first can skip one of a mod's hooks. When that happens, the transcript now says so, and the notice names two things: the event concerned and the plugin that did the skipping.